Ravi runs the observability platform at a logistics company. Traces from Claude for Excel and Claude for Word reach his OpenTelemetry collector, but his tracing backend routes data by resource attributes, the labels attached to everything a service emits. The add-in's data carries nothing that names an environment or a team.

Claude for M365 has a configuration key for this, `otlp_resource_attributes`. It adds attributes of your choice to the resource of every span and log record that the add-in sends to your own collector. Use it when the collector or backend routes or filters on resource attributes, or to record which team or user a span belongs to.

The attributes are not added to the metrics that the add-in sends to Anthropic. Ravi's deployment on Amazon Bedrock can set the key through a manifest, ID token claims or a bootstrap endpoint. The add-in ignores it when users sign in with a Claude account.